The set named `seenEventIds` is shared by both loops of the Java reconnect pattern for Claude Managed Agents (beta). It is a `HashSet<String>`. The history loop fills it with the id of every past event, and the live loop tries to add each streamed id and runs `continue` when `add` returns false.

```java
var seenEventIds = new HashSet<String>();
for (var past : client.beta().sessions().events().list(session.id()).autoPager()) {
    Optional<Map<String, JsonValue>> obj = past._json().orElseThrow().asObject();
    seenEventIds.add(obj.orElseThrow().get("id").asStringOrThrow());
}
for (var event : stream) { // Java SDK 3.3.0+
    Optional<Map<String, JsonValue>> obj = event._json().orElseThrow().asObject();
    if (!seenEventIds.add(obj.orElseThrow().get("id").asStringOrThrow())) continue;
}
```

Here `stream` was opened with `streamStreaming(session.id())` before the history loop.